`always_allow`, `always_ask` and `auto` are the three permission policies that a tool can have in Claude Managed Agents (beta). With `always_allow`, the server allows the call. With `always_ask`, the call is held until you approve it. With `auto`, the server evaluates the call and then allows it, denies it or pauses it for approval. Most tools should use `auto`. Switch a tool to `always_ask` when its changes outside the sandbox cannot be undone, or when end-user text you relay, or text in a tool result, should not be enough on its own to make it run.